**`inferenceGatewayOidcAuthFlow` (Claude Desktop on 3P)**

`inferenceGatewayOidcAuthFlow`, available since Claude Desktop 1.25927.0, sets how identity provider sign-in to an LLM gateway runs in Claude Desktop on third-party (3P). `browser`, the default, uses the system browser, and `broker` uses the OS Microsoft Entra broker. For `browser`, register the redirect URI `http://127.0.0.1:<port>/callback` with your identity provider, or `http://127.0.0.1/callback` for Entra. The key is deprecated in favor of `inferenceIdpAuthFlow` with `inferenceIdpOidc`, but it keeps working.